Keeping a manifest and a skill file in their folders during a Python upload requires stating each path explicitly. The Anthropic Python SDK names a plain file object by its base name alone, so individual files are wrapped as `(filename, file)` pairs:

```python
client = anthropic.Anthropic()

with (
    open(".claude-plugin/plugin.json", "rb") as manifest,
    open("skills/account-research/SKILL.md", "rb") as skill_md,
):
    plugin = client.organization.plugins.create(
        files=[
            (".claude-plugin/plugin.json", manifest),
            ("skills/account-research/SKILL.md", skill_md),
        ],
        marketplace_id="marketplace_01Lp8uM5qS1yG6tV3aW4kQ7r",
    )
```

Here `marketplace_id` is optional. A packaged plugin can instead be passed as one open file: `files=[archive], release_notes="First release"`. Either way the method is `client.organization.plugins.create(...)`, which calls the Plugins API available to Claude Enterprise organizations.